# Forum thread: "Fastest Claude model for two-sentence summaries in Python?"

**Question.** Our restaurant managers read guest comments between shifts and need quick digests. My prompt already gives good results. Which model should I call through the Claude API's Python SDK, and can I set `max_tokens` very low to gain more speed?

**Accepted answer.** For speed-critical work, use Claude Haiku 5.5. It has the fastest response times and still maintains high intelligence. The model ID is `claude-haiku-5-5`. Run it at low effort, since effort is that model's main control over speed and cost:

```python
import anthropic

client = anthropic.Anthropic()

message = client.messages.create(
    model="claude-haiku-5-5",
    max_tokens=1024,
    output_config={"effort": "low"},
    messages=[
        {
            "role": "user",
            "content": "Summarize this customer feedback in 2 sentences: [feedback text]",
        }
    ],
)
print(next(block.text for block in message.content if block.type == "text"))
```

Replace `[feedback text]` with the guest comment. The `print` call walks through `message.content` and outputs the first block whose type is `"text"`.

On your second question, your instinct about tokens is sound. Fewer tokens to process and fewer to generate mean a faster response, and that applies to the input prompt as well as the output. Shrinking `max_tokens` aggressively is the wrong place to save here, though. With Claude Haiku 5.5 at `low` effort, the value should still leave room for thinking, which is why a two-sentence summary is paired with 1024 above. The instruction "in 2 sentences" is what asks for a short visible answer.

**Follow-up from the asker.** How far can I trim the prompt itself?

**Reply.** Only as far as performance stays high. Finding the balance among prompt clarity, output quality and token count might take some experimentation, so cut a little and check the digests each time.